**Scenario: analyses for a device trial with a time-to-event primary endpoint**

The clinical-trial-protocol skill, part of Anthropic's anthropics/healthcare repository, supports both medical device and drug protocols. Suppose the draft concerns a device and its primary efficacy endpoint is time-to-event. These are the analyses that the skill's Step 4 calls for.

For efficacy, the model is Cox regression, written as `h(t) = h0(t) × exp(Treatment + [Covariates])`. The protocol presents the hazard ratio with its 95% confidence interval and p-value, along with Kaplan-Meier curves, the log-rank test and the median time-to-event. Schoenfeld residuals are used to check that hazards are proportional.

On the safety side, a device trial adds a block for device-related complications. It covers the frequency and type of device malfunctions, device-related infections and the need for removal or revision. It also includes a comparison with predicate device rates, if those are available.

Serious adverse events get a separate detailed table. It gives frequency by MedDRA System Organ Class and Preferred Term, the relationship to the study intervention, and the outcome: resolved, ongoing, fatal, or resolved with sequelae. Adverse events that lead to discontinuation have a table of their own. Each death is listed individually with a narrative stating the cause, the relationship to the intervention and the timing relative to the last dose.

Vital-sign reporting includes outliers, for example systolic blood pressure >180 mmHg or heart rate >120 bpm. If ECG or cardiac assessments apply to the trial, the protocol also reports how often the corrected QT interval (QTc) is >480 ms or increases by >60 ms, and how often left ventricular ejection fraction (LVEF) declines by >10% or is <50%.